Before an agent in Claude Managed Agents (beta) can use an Anthropic-managed secret, the secret needs a container and then an entry inside it. The container is called a vault. An app serving several tenants may make one for each tenant or user, while another app may keep one shared vault; the choice depends on your model. Either way, the SDK call that builds the container is `client.beta.vaults.create(...)`, and the call that fills it is `client.beta.vaults.credentials.create(...)`.